# How the authentication method determines the SDK client on `bedrock-mantle`

Requests to Claude in Amazon Bedrock reach the Messages API on the `bedrock-mantle` endpoint. A request can present a bearer token, or it can carry an AWS SigV4 signature made with AWS credentials. The SDKs offer two kinds of client, and only one kind can sign.

The standard client can be redirected to Bedrock with two settings. Its base URL becomes `https://bedrock-mantle.{region}.api.aws/anthropic`, with an AWS region filled in, and its API key option receives the bearer token. This arrangement authenticates with bearer tokens and nothing else. In Python:

```python
from anthropic import Anthropic

client = Anthropic(
    base_url="https://bedrock-mantle.us-east-1.api.aws/anthropic",
    api_key=bearer_token,
)
```

An application that must sign with SigV4 has to use the Bedrock Mantle client for its language. The table gives both sets of names.

| Language | Standard client (bearer token only) | Base URL option | Token option | Required for SigV4 |
| --- | --- | --- | --- | --- |
| Python | `Anthropic` | `base_url` | `api_key` | `AnthropicBedrockMantle` |
| TypeScript | `Anthropic` | `baseURL` | `apiKey` | `AnthropicBedrockMantle` |
| Go | `anthropic.NewClient()` | `option.WithBaseURL()` | `option.WithAPIKey()` | `bedrock.NewMantleClient()` |
| Java | `AnthropicOkHttpClient.builder()` | `.baseUrl()` | `.apiKey()` | `BedrockMantleBackend` |
| C# | `AnthropicClient` | `BaseUrl` | `ApiKey` | `AnthropicBedrockMantleClient` |
| PHP | `Anthropic\Client` | `baseUrl` | `apiKey` | `MantleClient` |
| Ruby | `Anthropic::Client` | `base_url` | `api_key` | `Anthropic::BedrockMantleClient` |
| Rust | `Client::builder()` | `.base_url()` | `.api_key()` | `bedrock_mantle::Client` |

Capitalization differs between close neighbors: TypeScript spells the option `baseURL`, PHP spells it `baseUrl`, and C# uses `BaseUrl`. The base URL stops at `/anthropic`, while the full Messages endpoint is `/anthropic/v1/messages`.